**Q: A teammate's older Claude Code failed to upload a repo bundle for a cloud session and said "Please set up GitHub on https://claude.ai/code". That means GitHub isn't configured, right?**

Not necessarily. Before v2.1.251, Claude Code ended the repository bundle failure message with `Please set up GitHub on https://claude.ai/code` even when the check on cloning from GitHub had only failed transiently, for example from a network error, a timeout, or a temporary server error. Following setup advice couldn't clear that kind of failure.

From v2.1.251, the transient case ends with "The GitHub App preflight failed transiently (network or service hiccup) — retry in a moment to start from GitHub instead", and the recovery is to rerun the command after a moment.